**Moving a human review gate from streaming to webhooks**

Taking a human-in-the-loop agent on Claude Managed Agents from development to production does not mean rewriting its data tools. The handlers that read and write the database stay exactly as they were in the streaming version, and only what triggers them is different. Under the webhook design, an escalated case is placed in a queue for a reviewer, and the verdict is returned afterward by POSTing a `user.custom_tool_result` event, the event that answers a custom tool call. The webhook that starts this flow is `session.status_idled`.